**Do I still need my own while loop if I switch to the SDK's tool runner?**

I've been writing `while (true)`, checking `stop_reason`, pushing results into `messages`... every project, same thing. Does the tool runner in the Claude SDKs just wrap one step of that, or the whole thing?

It replaces the whole thing. The tool runner, which ships in beta in the Claude SDKs, handles the entire tool use / tool result loop internally. Three pieces of hand-written code disappear:

- the `while` loop that keeps calling the API,
- the switch on the stop reason that decides whether Claude is finished,
- the code that manually pushes `tool_result` blocks back into `messages`.

What remains is describing each tool once, sending the prompt, and waiting for the result. In TypeScript you create the runner with `client.beta.messages.toolRunner()` and await it.